Devon shares checking, savings, and a credit card from one bank login with Claude. He'd like to drop just the card, and he assumes that doing so will also erase last month's chat about his spending.

Neither assumption matches how unlinking works in Personal Finance, Claude's beta for linked financial accounts on Pro, Max, and Ultra plans in the US. A single account can't be unlinked. Unlinking a bank removes every account linked with that bank login, so all three of Devon's accounts go together, and Claude stops reading them. What Claude already said remains in his chats, and in any artifacts or shared links until he removes them. He can link the bank again later and choose which accounts to share. If this is his last linked bank, his dashboard, including widgets and budgets, also resets permanently.